Removing a tool and confining a tool are different requests in Claude Managed Agents. To stop an agent from running shell commands, switch `bash` off in `agent_toolset_20260401`:

```json
{
  "type": "agent_toolset_20260401",
  "configs": [{ "name": "bash", "enabled": false }]
}
```

To keep web access while narrowing the reachable sites, leave `web_search` or `web_fetch` on and restrict it with `allowed_domains` or `blocked_domains`. The on/off flag, `enabled: true/false`, works for every tool in the toolset.